A team lead is tired of telling reviewers the same house rules and the same quirks of an old codebase. If she brings in an AI reviewer, she wants it to remember these things from one review to the next.

Greptile addresses this with sub-agents, helper agents that take on one part of a larger job. It makes heavy use of the Claude Agent SDK's sub-agent capabilities, and one sub-agent handles memory retrieval. That sub-agent pulls from a bank of information containing the coding standards the team has expressed and the idiosyncrasies Greptile has learned about the codebase. The bank also holds context from documentation, claude.md files and cursor rules. According to Anthropic's case study of Greptile, this accumulated knowledge informs every review.